Loredana Crisan, Chief Design Officer at Figma, said that Claude Opus 4.6 "generates complex, interactive apps and prototypes in Figma Make with an impressive creative range." In the same statement, quoted in Anthropic's case study on Figma, she said the model translates detailed designs and multi-layered tasks into code on the first try.